**How do I get the warmup agent in Anthropic's agent-sdk-workshop to act like Stage 2 of the guided demo?**

Take `"memory"` out of `TOOL_CATEGORIES` and run the breakout again. `TOOL_CATEGORIES` is the list in which the `00-warmup` breakout names the tool categories that the company-briefing agent receives, and memory is one of them. The starting config has tools, subagents and memory all on, which corresponds to Stage 3 of the guided demo. With the `"memory"` entry deleted and everything else left alone, re-run:

```bash
./workshop breakout 00-warmup
```

The behavior you see now is meant to be recognizable as Stage 2 of the guided demo.